When a Claude Code status line shows a spend percentage that doesn't match the dollar figures next to it, timing is a known cause. The dollar amounts can trail `used_percentage` by about five minutes, because Claude Code asks the Claude apps gateway for them separately, roughly every five minutes while you're sending requests. The fields on that slower schedule are `used_usd`, `limit_usd`, and `period` in `rate_limits.spend_limit` (v2.1.284 or later for Claude Code and the gateway alike).